**Declaring what a hosted artifact page may use at runtime**

A hosted artifact page that calls connectors or uses other runtime features lists them in a declaration keyed by capability name. If that declaration names something unavailable to the account, or supplies an invalid config, the artifact service's validation rejects the publish. In the TypeScript Agent SDK (v0.3.235 or later), this is the `capabilities` field of the `Artifact` tool. A redeploy without the field preserves the stored declaration; an empty object erases it:

```json
{ "file_path": "app.html", "url": "<existing artifact URL>", "capabilities": {} }
```

Sessions authenticated with an API key don't meet the publishing conditions, and Agent SDK sessions have the tool off by default.